Gareth, a solo agent juggling three listings, starts most mornings unsure what to do first and ends them with follow-ups he forgot to write down.

The BoldTrail plugin for Claude covers both ends of his day. In the morning he can ask Claude for a short, prioritized to-do list for the day. As work comes up, Claude can create tasks in his BoldTrail account, and it can complete tasks when he says they are done. When a seller agrees to meet, Claude can book an appointment with that contact. The plugin's listed tools include `createTask`, `completeTask`, `getTasks` and `getAppointments`. Gareth needs a BoldTrail account to sign in, and every task or appointment is created as him.